**I keep hearing the word "Workspace" from people who build on Anthropic's API. I'm new to all this, so what is one, actually?**

A Workspace, in the Anthropic API Console, is a unique environment for managing part of your Claude usage. Anthropic's September 2024 announcement named three things that Workspaces let a developer do. You can organize resources, such as API keys, usage data and settings. You can streamline access controls, since user permissions can be assigned per workspace. And you can set custom spend limits and rate limits on a more granular level. The feature exists to make several Claude deployments easier to manage at the same time.